An intern was asked to upload the team's finished list of counterparty names. Two similar files sit in the shared folder, and he picks one without opening it.

The tres-import-contacts skill in the TRES Finance plugin for Claude Code catches two kinds of file that contain nothing to import. When a file has headers but no data rows, it tells the user. It also tells the user when every row has a blank Contact Name, which the skill says probably means the unfilled template was uploaded by mistake.

The second case fits the contacts workflow: unidentified addresses are exported first, and someone then fills in names and tags. Contact Name is the label assigned to an address, and rows without one are skipped, so an all-blank file leaves nothing to send. The intern should find the filled-in copy and provide that instead.